# Worked example: scoring tool definitions with an eval on Claude Sonnet 5

An eval is a fixed set of test questions with known right answers, run against Claude and scored. For tool use in the Claude Messages API, it shows whether new tool definitions (the JSON blocks that describe your tools to Claude) are better than the old ones.

**Setup.** In a Claude Academy demo recorded in September 2026, the fictional consultancy Meridian tested whether Claude called the right tools. The eval held 30 questions an employee would ask, each labeled with the right tool calls. Meridian ran the questions twice on Claude Sonnet 5 (`claude-sonnet-5`), once per set of tools.

| Set of tools | Number of tools | Score |
|---|---|---|
| Thin, one-line descriptions | 6 | 14/30 (47%) |
| Consolidated, rewritten definitions | 3 | 26/30 (87%) |

The model was the same in both runs. Results may differ on newer models.

**Working on a single failure.** Once an eval exists, it supports small repairs. Find the part of the definition at fault, change that part alone, and run the eval again.

Suppose a failed question shows a call to the wrong tool, or more calls than the question needs. The `description` is the part to change: say what each tool does and when to use it, and combine tools that overlap.

Suppose the call instead carries a value of the wrong type or format, such as `0142` in place of `MEG-2026-0142`. The schema and the examples are the parts to change: give the format in that parameter's own description and add `input_examples`.